Spending 10 to 15 percent less on each resolved support ticket is a goal that many organizations set when they adopt an improved routing system, such as one in which Claude classifies incoming requests. The range is not universal, since benchmarks differ widely. It reflects an expectation that more efficient routing should lower expenses over time. The metric behind the goal is cost per ticket, which is calculated as the average cost to resolve each ticket and can be useful whether or not an LLM is involved.